Fatima wrote a small in-house login service for her architecture firm and keeps its endpoint addresses on a wiki page that developers copy from. She is now adding a remote MCP server so colleagues can search project files from Claude, and she can't see how Claude would learn those addresses.

Claude reads them from discovery metadata that the authorization server, her login service, must serve itself at its `/.well-known/` paths. Two formats are accepted: RFC 8414 authorization server metadata or OpenID Connect Discovery 1.0. Either one is enough. The host must also be reachable from Anthropic's published egress range, the IP range that Claude's requests come from, so a login service visible only on the office network won't work. Fatima publishes the metadata, opens the host to that range, and lists its issuer URL first under `authorization_servers` in the MCP server's protected resource metadata.